**`created_by`, `principal` and `scope` in a Revoke API Key response**

`created_by`, `principal` and `scope` are nested objects in the example `APIKey` object returned by the Claude API's Revoke API Key endpoint, which permanently turns off a key. `created_by` has an `id` and a `type` of `"user"`. `principal` has a `type` of `"user_actor"` and a `user_id`. `scope` has a `type` of `"workspace"` and a `workspace_id`.

```json
{
  "created_by": {
    "id": "user_01WxYzAbCdEfGhJkMnPqRsTu",
    "type": "user"
  },
  "principal": {
    "type": "user_actor",
    "user_id": "user_01WxYzAbCdEfGhJkMnPqRsTu"
  },
  "scope": {
    "type": "workspace",
    "workspace_id": "wrkspc_01AbCdEfGhJkLmNpQrStUvWx"
  }
}
```